**I'm brand new to Zoom's Video SDK for Web, and the skill for it in the Zoom plugin for Claude links to a whole pile of documents. I just want to add a feature or two. Which one should I open before the others?**

Open the SDK Architecture Pattern, at `concepts/sdk-architecture-pattern.md`. The video-sdk/web skill in the partner-built Zoom plugin (anthropics/knowledge-work-plugins repository) calls it "your key to unlocking the entire SDK" and says to read it first. It is also where the skill routes any question about how to implement a feature. The skill summarizes the pattern in five steps: create the client, initialize the SDK, join the session, get the stream, then use features and listen to events. After that, the Singleton Hierarchy document shows how to navigate to a given feature.